The beta of Compliance API coverage for Claude Cowork and Claude Code, announced by Anthropic on August 11, 2026, came with stated exclusions. It did not include Claude Code on the web or Claude Code accessed through the Claude Platform. It also left out sessions run on Amazon Bedrock, Google Cloud's Vertex AI, or Microsoft Foundry.